Lap numbers already sit in Java collections inside a marathon training log, and the developer wants them as structured JSON on a request to Claude without writing brackets and commas by hand. In the Anthropic Java SDK, `JsonValue.from(...)` accepts the collections directly. A `List` becomes a JSON array, a `Map` becomes a JSON object, and collections placed inside each other produce nested JSON.

```java
import com.anthropic.core.JsonValue;
import java.util.List;
import java.util.Map;

// ["Hello", "World"]
JsonValue words = JsonValue.from(List.of("Hello", "World"));

// { "a": 1, "b": 2 }
JsonValue counts = JsonValue.from(Map.of("a", 1, "b", 2));

// { "a": [1, 2], "b": [3, 4] }
JsonValue laps = JsonValue.from(Map.of("a", List.of(1, 2), "b", List.of(3, 4)));
```

The third line matches the training log's data, with one list per key. A single call to `from(...)` around the outer map is enough, and the inner lists need no wrapping of their own.